A market researcher's team writes industry briefs with Claude Opus 4.7. Her manager proposes changing to Claude Opus 4.8 for one reason: he hopes that it will know about mergers announced in the spring of 2026.

The number to compare is the knowledge cutoff, meaning the date up to which each Claude model's training data reaches. Claude Opus 4.8 and Claude Opus 4.7 were both trained on data up until January 2026, so the change would not move that date. Either model may be unaware of a merger announced after January 2026 and may not have accurate information when asked about it. If a later cutoff is the goal, Claude Opus 5 was trained on data up until May 2026 and Claude Opus 5.5 up until June 2026. The Models overview page in the Claude Docs gives more detailed information for comparing models.